A travel planning app searches flights and hotels in the background. The flight search returns first, and the developer expects Claude to summarize it while the hotel search continues. The chat window shows nothing, and the response holds an empty block followed by a call to `wait`.

Both searches are async tool calls on the Claude API, and `wait` is the tool that Claude uses to wait for a result. Claude can report on one call and then use `wait` for another, which makes the report text written before a tool call. On some Claude models, such text can come back as a `thinking` block instead of a `text` block. With `thinking.display` at its default on those models, that block is empty.

An app that renders only `text` blocks can miss the summary. If the report has to be shown, give Claude a tool that sends the user a message.